**Design note: human checkpoints around Claude Tag on GitHub**

*Context.* Our engineers hand code work to Claude Tag in Slack channels. This note records which checkpoints come built in and which we must configure.

*Identity.* From a channel, Claude's GitHub requests always act as the Claude GitHub App, whose GitHub Actions permissions are fixed. Registering `api.github.com` as a custom connector with one of our tokens wouldn't alter them.

*Checkpoint we get by default.* Claude can't approve a workflow run that is waiting on approval, and it can't approve that run's pending deployments. Such requests come back with a `403`. Because GitHub places that hold for a person, one of us releases it from the repository's **Actions** tab on github.com.

*Checkpoint we must add.* We want two people to approve Claude's pull requests before merge. GitHub offers two mechanisms, each configured in a branch protection rule or ruleset on every branch Claude targets.

1. The built-in requirement for two approving reviews. It needs no custom code, but it also covers pull requests that people open.
2. A required status check that we write and maintain, such as a GitHub Actions workflow. It passes for pull requests people open and fails for those authored by `claude[bot]` until two people approve. A GitHub Enterprise Server setup would test for its own app's `<slug>[bot]` login.

*Decision.* We take option 2, accepting the maintenance so that our own pull requests keep their current rules. We also enable dismissal of stale approvals when new commits are pushed, which either option calls for, so that a later push can't inherit an earlier approval.